**Q: My Zoom Probe SDK integration is misbehaving and I'm short on time. Does the Zoom plugin's probe-sdk skill have a quick checklist? Also, where are its environment settings documented?**

Yes to the checklist. The probe-sdk skill in the Zoom plugin for Claude includes `RUNBOOK.md`, a 5-minute preflight and debugging checklist, listed under its operations material. Environment settings are covered in `references/environment-variables.md`, which describes the optional `.env` keys and how to source their values. Both files are linked from the skill at `partner-built/zoom-plugin/skills/probe-sdk/SKILL.md` in Anthropic's knowledge-work-plugins repository, which also links `troubleshooting/common-issues.md`.